Dara, a data engineer returning from a long leave, starts Claude Code on the laptop she left in a drawer. The company's device settings have synced, and startup shows:

```
Gateway login is configured in managed settings, but this Claude Code build does not include Cloud gateway support.
```

While she was away, her organization adopted Claude apps gateway, a service it runs so that developers sign in through the company's identity provider. The managed settings on her laptop already ask for that kind of login, as the first half of the message says. The second half names the actual problem: her installed Claude Code build predates gateway support, so it can't do what the settings ask.

The fix is on Dara's side. She updates Claude Code to a release that includes Cloud gateway support.